**Any hard numbers showing that an earlier compaction point saves money on Claude Haiku 5.5?**

Anthropic tested this internally with Claude Haiku 5.5, using compaction at a token threshold and turns of 10,000 tokens. Setting `trigger` to 90,000 cost 70% less per request than the default of 150,000.

The pricing rule behind it: on the Messages API, a Claude Haiku 5.5 request whose prompt exceeds 100,000 tokens, cache reads and writes included, costs 5 times as much for every token, output too. The 90,000 figure belongs to that 10,000-token turn size. For your own conversations, pick a value a little below 100,000 minus your prompt's largest growth between requests, and treat the 70% as directional rather than guaranteed.